**Seeing your published pages and the ones shared with you**

To get one list of the interactive claude.ai pages you own together with those other people have shared with you, you don't have to leave Claude Code. These pages are artifacts, available on Pro, Max, Ultra, Team, and Enterprise plans. The listing puts the current session's entries ahead of the rest and labels them **This session**. Run `/artifacts` to bring it up.